# Exercises: predict the preserved-thinking result on the Claude API

When the Claude API receives a replayed `thinking` block, it runs two tests. The *model check* asks whether the model now reading the block reads blocks from the model that produced it. The *prefix check* then asks whether the conversation before the block is unchanged. For each change between two requests, decide which check is involved.

**1.** The second request sets `stream`, alters `tool_choice`, adds `stop_sequences` and updates `metadata`.

**2.** The `model` field moves from `claude-opus-5` to `claude-opus-5-5`; everything else is the same.

**3.** A new JSON library reorders keys, writes `1.0` where the old one wrote `1`, and the client trims a trailing newline from a text block.

**4.** The `tools` array gains an entry with `defer_loading: true` that has not been referenced anywhere.

**5.** The client edits the `thinking` configuration and raises the effort in `output_config`.

## Answers

**1.** Neither check is involved. These fields are not in the compared prefix today, and the same holds for `max_tokens`, `service_tier`, `temperature` and other sampling parameters.

**2.** Only the model check is involved. `model` is outside the compared prefix, so a switch alone never fails the prefix check; the model check is reported separately as `model_binding_mismatch`.

**3.** The prefix check passes. It ignores key order, `1` versus `1.0`, and whitespace at either end of a text block. Whitespace-only text blocks are ignored too, and string content equals a single text block with the same text.

**4.** The prefix check passes, on the condition that the deferred tool is still unreferenced.

**5.** The prefix check passes, since neither `output_config` nor the `thinking` configuration is currently compared.